`target` is the part of a Claude API federation rule that names the identity receiving minted OAuth access tokens; the rule itself binds an external OIDC identity to Anthropic. The beta Update Federation Rule endpoint returns it with `type` set to `"service_account"`, a `service_account_id` (prefixed `svac_` in the example response) and a `service_account_name`. It is currently always a service account target. Calling the endpoint takes an `org:admin` OAuth access token, as Admin API keys are not accepted.

```json
{
  "target": {
    "service_account_id": "svac_01SDCCSbTxrXDpWc1phhtcfK",
    "type": "service_account",
    "service_account_name": "service_account_name"
  }
}
```